`ListWorkspaces` shares a trait with the user profile IAM actions on Claude Platform on AWS: all of them are account-scoped. The profile group consists of `CreateUserProfile`, `GetUserProfile`, `ListUserProfiles`, `UpdateUserProfile`, `DeleteUserProfile`, and `CreateUserProfileEnrollmentUrl`. None of these seven actions is granted by a statement whose `Resource` is a workspace ARN, which has this form:

```text
arn:aws:aws-external-anthropic:{region}:{account-id}:workspace/{workspace-id}
```

The statement has to use `Resource: "*"` instead.